**The `response_format` parameter**

`response_format` selects the output format of the sample search tool in the Node/TypeScript guide of Anthropic's mcp-builder skill, which covers v1 of the MCP TypeScript SDK. It is validated with Zod's `z.nativeEnum` against a TypeScript enum called `ResponseFormat` and defaults to `ResponseFormat.MARKDOWN`. The value 'markdown' is for human-readable output, and 'json' is for machine-readable output.

```typescript
enum ResponseFormat {
  MARKDOWN = "markdown",
  JSON = "json"
}

response_format: z.nativeEnum(ResponseFormat)
  .default(ResponseFormat.MARKDOWN)
  .describe("Output format: 'markdown' for human-readable or 'json' for machine-readable")
```